The checkout button on Jonas's online shop does nothing when clicked, yet the code looks correct when he reads it. He keeps switching between the browser and his terminal, describing to Claude Code what the page did and hoping his description is accurate enough.

Because the trouble shows up in the running site, the Claude Code option that fits is the Chrome integration, the best choice for debugging live web applications. Claude Code is Anthropic's agentic coding tool: it reads a codebase, edits files, and runs commands. Beyond its Terminal, VS Code, JetBrains, Desktop, and Web surfaces, it also integrates with CI/CD, chat, and browser workflows, and Chrome is the browser one. For a fault like Jonas's, which appears only while the application is live in the browser, the Chrome integration is where he should turn.